An extra tool round, meaning one more cycle in which Claude calls a tool and continues from the result, is a costly thing for a prompt to cause. One measured decomposition of a Claude-powered app's spending found that a single such round added roughly a third of the per-case cost. Prompt text that was longer but inert, triggering no action, was nearly free in that measurement, though only when it was cached. An eval-driven cost-reduction search therefore treats triggered actions, rather than prompt length, as the thing cost scales with. Re-measure the figure on your own eval.